When other Claude Managed Agents sessions keep seeing outdated memories from a self-hosted session, you can let the worker sync more often than its 15-second default, down to a floor of 5 seconds. The price is a higher number of memory store requests. Units vary by SDK: a 10-second minimum gap is `10 * time.Second` in Go, `10_000` in TypeScript, and `10` in Python. The `EnvironmentWorker` option is `MemorySyncInterval` in Go, `memorySyncIntervalMs` in TypeScript, and `memory_sync_interval` in Python. The feature is in beta.